**How to write the round-trip loop for an agentic search agent on the Messages API (Python)**

The Claude Cookbook's agentic search harness, published June 25, 2026, runs `claude-sonnet-5-5` with the `web_search`, `web_fetch` and `code_execution` server tools through the Anthropic Python SDK (`anthropic>=0.111.0`) and its beta messages interface. Because these tools execute on the server, one streamed call can include several rounds of Claude writing and running search code. In the cookbook's demo, one question finished in a single turn after 4 code-execution calls and 56 seconds. Longer questions return with `stop_reason="pause_turn"` as a checkpoint, and the client has three jobs after each response.

1. Copy the container ID into the next request so that sandbox state survives across turns.
2. Append the entire response as an assistant turn, then drop history older than the latest compaction block, which is the summary that the server writes when it compacts the conversation.
3. Branch on `stop_reason`.

```python
for turn in range(max_turns):  # max_turns defaults to 100
    with client.beta.messages.stream(**request) as stream:
        response = stream.get_final_message()

    if getattr(response, "container", None) is not None:
        request["container"] = response.container.id

    messages.append({
        "role": "assistant",
        "content": [b.model_dump(exclude_none=True) for b in response.content],
    })
    messages[:] = truncate_to_last_compaction(messages)

    if response.stop_reason == "end_turn":
        return "".join(
            b.text for b in response.content if getattr(b, "type", "") == "text"
        )
    if response.stop_reason not in ("pause_turn", "max_tokens"):
        raise RuntimeError(f"unexpected stop_reason={response.stop_reason}")
raise RuntimeError(f"did not finish within {max_turns} turns")
```

Here `request` holds the call's parameters, including the `messages` list. The helper `truncate_to_last_compaction` keeps the original user prompt plus everything from the most recent compaction block onward. An `end_turn` response supplies the final answer, built by joining its text blocks. Both `pause_turn` and `max_tokens` lead to another API call. Any other stop reason raises an error, and so does running out of turns.